**Validation report says `total_plugin_count` is 0. We have a dozen plugins in there. What happened?**

Look at `manifest_error` and `manifest_error_code` in the same report. In the Claude Enterprise Plugins API, `total_plugin_count` is the number of plugins that `marketplace.json` declares, and it is `0` when that file could not be read. A zero can therefore mean that validation never got to your plugins.

The two manifest fields are set when nothing could be validated. That happens when the repository or archive could not be read, or when `marketplace.json` is missing, malformed, or over a limit. This applies to reports from both `validate_repository` and `validate_archive`.